Before Claude can take a task off your plate, it needs to know where the relevant material is kept. Someone using the desktop app points it at a folder on their computer, while someone working outside the desktop app picks a project instead. If other useful context sits behind connectors, those get switched on as well. With Claude open and these choices made, the remaining step for delegating to Claude Cowork is writing the prompt.